The environment variable `DISABLE_TELEMETRY`, set to `1`, stops Claude Code's operational telemetry. It matters to organizations using customer-managed encryption keys (CMEK) on Claude Platform because of one gap in coverage. When Claude Code connects through an LLM gateway or proxy, meaning `ANTHROPIC_BASE_URL` has a custom value, CMEK does not apply to that telemetry.

```bash
export DISABLE_TELEMETRY=1
```